**Q: To call Claude through a cloud provider from Java, I replace `anthropic-java` with the provider's artifact, right?**

No, you keep both. In the Anthropic Java SDK, each cloud platform ships as a separate dependency that provides a `Backend`, the platform-specific implementation you hand to the client. The base `anthropic-java` artifact still supplies `AnthropicOkHttpClient`, so install the platform artifact next to it and use the same version for the two. For Amazon Bedrock in Gradle:

```kotlin
implementation("com.anthropic:anthropic-java:3.27.0")
implementation("com.anthropic:anthropic-java-bedrock:3.27.0")
```

Next, create the backend and pass it to `.backend()` on `AnthropicOkHttpClient.builder()`:

```java
AnthropicClient client = AnthropicOkHttpClient.builder()
    .backend(BedrockBackend.fromEnv())
    .build();
```

The other supported platforms follow this pattern, each with its own artifact and `Backend` class.